For working on Jira issues from Claude, six tools are listed, each named for its operation. Getting, creating and editing an issue appear as `getJiraIssue`, `createJiraIssue` and `editJiraIssue`. Transitions appear as `transitionJiraIssue`, comments as `addOrEditJiraIssueComment`, and search with JQL as `searchJiraIssuesUsingJql`. All six belong to the tool list of the Atlassian connector in the Claude marketplace.